The `custom-connector` skill in Anthropic's Claude for Manufacturing plugin limits the opening questions in a connection-plan reply: "Three, not a questionnaire." Each question carries a label saying who answers it. The skill's example directs one to the ERP administrator, covering version, hosting and whether the licence includes API access. Another goes to the MES (manufacturing execution system) developer, asking where the data lives and whether hours are measured or backflushed. The third is for the person asking, about what the data is for and how fresh it must be.